**Picking the date window when two analytics reports refreshed at different times**

On the morning of the 13th, an engineer needs per-token rates for a Claude model. The Pricing page will not load, so she moves to the second choice, which is to derive realized rates from the Usage and Cost Analytics API. Asking the account's owner for current rates would be third. A remembered rate, for any model, would be the last resort and would be tagged "unverified - from memory" wherever it showed up.

Her first reads return these illustrative freshness values:

| Endpoint | `data_refreshed_at` |
|---|---|
| `GET /v1/organizations/analytics/cost` | 12th, 14:20 UTC |
| `GET /v1/organizations/analytics/usage` | 13th, 03:05 UTC |

The earlier value, 14:20 UTC on the 12th, caps `ending_at`. Both ends of the range must also land on UTC midnights, so the latest usable `ending_at` is 00:00 UTC on the 12th. Midnight on the 13th precedes the `/usage` refresh but falls after the `/cost` refresh, so it is ruled out. She sets `starting_at` to 00:00 UTC on the 5th and sends that same range to both endpoints.

Next she removes the `priority` service-tier rows, since token cost reads zero there. For each group that remains, an amount of A cents from `/cost` over N matching tokens from `/usage` gives A / N cents per token.

Two checks remain before she uses the result. If the model has long context pricing, meaning its prices change with prompt length, the derived rate must be checked against the Pricing page before use. If the organization is on a seat-based Claude Enterprise plan, both endpoints reflect usage credits only, and she asks the account's owner for rates when she cannot derive them.